`.env` and `compose.config.yaml` are the two files to handle when rolling back self-hosted Claude Managed Agents on Docker Compose. Save a copy of both from the new Compose directory, because repeating the upgrade overwrites them and they might hold your only copy of a secret. Next, open the same two files in the old Compose directory, where the stack ran before the upgrade.